Card, Apple Pay, Google Pay and a gift wallet are the payment options open to someone buying an item that Claude found for them through Supraise. The choice of size or colour is made at the same place, on the product's Supraise page, which opens from the product that Claude displayed. This applies to every product surfaced by the plugin named Shopping by Supraise.